Customers and sales, finance, onboarding, operations and workforce: these five topics each have their own skill in one Claude marketplace plugin. Every skill name begins with the same prefix and ends with its topic, giving `netsuite-suiteskills-customers-sales`, `netsuite-suiteskills-finance`, `netsuite-suiteskills-onboarding`, `netsuite-suiteskills-operations` and `netsuite-suiteskills-workforce`. The plugin whose listing shows these five included skills is NetSuite SuiteSkills.